# Pairs that collide: available features with a catch on Claude Platform on AWS

Each item below works on Claude Platform on AWS by itself. The trouble appears when two are combined.

| Combination | Result | What to do |
| --- | --- | --- |
| Memory store + self-hosted environment (Claude Managed Agents) | The session is rejected at creation | Use a cloud environment |
| `inference_geo` + a model earlier than Claude 4.6 | 400 error | Use Claude 4.6 or later, or omit the parameter |
| Zero Data Retention (ZDR) + enabling HIPAA readiness in the Claude Console | A requirement is unmet | Set up a separate organization in another AWS account |
| Customer-managed encryption key in any workspace + accepting the Business Associate Agreement (BAA) | Anthropic might not email the acceptance record | Download the BAA from the **HIPAA compliance** card after accepting |

The first row surprises teams because memory stores and self-hosted sandboxes both belong to the platform's Claude Managed Agents offering, together with agents, environments, sessions, scheduled deployments, credential vaults, webhooks and multiagent orchestration. On first-party Claude Managed Agents the pair is allowed.

The second row concerns the request parameter that picks the geography in which inference runs. Claude Haiku 4.5 and the deprecated Claude Opus 4.5 predate its support.

The third row needs lead time. The separate organization must have its own active private offer, the person enabling readiness needs the Admin role, and the card may take a day or more to show up once the offer is accepted. The Anthropic account representative or the Anthropic sales team handles cases where requirements are unmet or the card stays absent.